**Q: Ship Your First Managed Agent: how do I launch the dashboard, where does the agent find the log, and which SDK version was it tested on?**

Start the dashboard with:

```
streamlit run app.py
```

Its chat panel shows which of the workshop's parts are on. The log is mounted in the agent's container at `/mnt/session/uploads/app.log`.

This Claude Managed Agents workshop, from anthropics/cwc-workshops, was tested with `anthropic==0.116.0`. A newer SDK release might not match the call shapes written in the stub comments of `agent.py`, which are the notes on the placeholder functions that Claude Code fills in. For that situation the workshop's CLAUDE.md gives Claude Code a specific instruction: if a call shape in a stub comment disagrees with a newer SDK, it should say so instead of guessing.